**How to set your privacy choices for Anthropic's analytics and marketing cookies**

Anthropic gives you three ways to control how and when your personal data is shared or used through the cookies on its websites:

1. On anthropic.com, go to the footer and click "Terms and policies > Privacy choices".
2. On claude.ai, open the overflow menu and click "Settings > Help > Your privacy choices".
3. In your browser, enable global privacy controls.

One limit applies throughout: necessary cookies, which keep basic functions of the Services working, cannot be refused. The controls matter for the two categories that the Services do not depend on.

**Analytics.** These cookies improve the performance of Anthropic's Services, for instance through analysis of site traffic and of how visitors interact with the website. Anthropic's own are `ajs_anonymous_id` and `ajs_user_id`, which last 1 year on anthropic.com and claude.ai. Google supplies various Google Analytics cookies. LinkedIn supplies four on anthropic.com and claude.ai: `li_giant` (7 days) and `oribi_cookie_test` (session only) for conversion tracking analytics, and `oribili_user_guid` (1 year) and `ln_or` (1 day) for analytics.

**Marketing.** Every cookie that Anthropic lists in this group comes from a third party and serves targeted marketing. The six providers are Google, through various Google Advertising cookies, and Facebook, Reddit, TikTok, Twitter and Microsoft. LinkedIn is absent from that list, since Anthropic classes its cookies under analytics.